**Dropped a file in the listeners folder and nothing fires. Other listeners work. Why?**

Check the exports and the console log. The Claude Agent SDK email-agent demo loads each TypeScript listener file with `await import(filePath)` and skips bad files without stopping:

```typescript
try {
  const module = await import(filePath);
  if (!module.config || !module.handler) {
    console.error(`Invalid listener ${filename}: missing config or handler`);
    return;
  }
  // Load listener...
} catch (error) {
  console.error(`Failed to load ${filename}:`, error);
  // Continue loading other listeners
}
```

A file that lacks either the `config` or the `handler` export is logged as invalid and skipped. A file whose import throws is logged as failed to load, and the other listeners continue loading, so they keep working while yours stays inactive.